**Can my pipeline create its own admin access from scratch?**

*I want fully hands-off provisioning of Claude Workload Identity Federation, including the rule that lets CI act as admin. Possible?*

One step stays manual. For CI or automation to manage Workload Identity Federation (WIF), it needs a federation rule with `oauth_scope: org:admin` that targets a service account whose `organization_role` is `admin`. A person must create that rule in the Claude Console. Granting organization-admin access to a workload is a deliberate human action, and automation cannot bootstrap it for itself.

You do this once for each organization. Afterward, that single trusted workload can manage federation issuers and every workspace-scoped federation rule through the Claude Admin API.